**Q: I want my Claude Code plugin to keep tools away from `.env` files and from paths that climb out of a directory. What's the recommended hook logic?**

Read the path with `jq`, then deny the two patterns. The hook-development skill in Anthropic's plugin-dev toolkit recommends that a command hook check `.tool_input.file_path` for `..` (path traversal) and `.env` (sensitive files). In this code, `$input` holds the JSON read from stdin with `input=$(cat)`:

```bash
file_path=$(echo "$input" | jq -r '.tool_input.file_path')

# Deny path traversal
if [[ "$file_path" == *".."* ]]; then
  echo '{"decision": "deny", "reason": "Path traversal detected"}' >&2
  exit 2
fi

# Deny sensitive files
if [[ "$file_path" == *".env"* ]]; then
  echo '{"decision": "deny", "reason": "Sensitive file"}' >&2
  exit 2
fi
```

Each branch writes a deny decision to stderr and exits with code 2, a blocking error that feeds stderr back to Claude. The skill's `examples/validate-write.sh` and `examples/validate-bash.sh` are complete examples.